**Worked example: reading a civil chart from `/claim-chart`**

The `/claim-chart` skill in Anthropic's claude-for-legal repository illustrates its civil mode with a five-element contract chart. Three of its rows follow.

```markdown
| [#] | Element | Evidence supporting (pin-cited) | Evidence contradicting | Strength | State | Verified |
|---|---|---|---|---|---|---|
| 1 | Existence of a contract | [Ex. 3, MSA § 1; Smith Dep. 22:4–14] | none | strong | supported | ☐ |
| 2 | Plaintiff's performance | [Jones Decl. ¶¶ 4–9] | [Doe Dep. 101:3–11: "they never delivered Phase 2"] | moderate | disputed | ☐ |
| 4 | Causation | — | — | none | needs-discovery | ☐ |
```

The patent-mode example keeps the number, State and Verified columns but fills the middle with Element (verbatim), Accused feature, Evidence (pin-cited) and Mapping.

**Read at the motion for summary judgment (MSJ) phase.** The skill asks whether each element has a genuine dispute of material fact. Row 1 is `supported` with no contradicting evidence, so if that support is the movant's, the row is summary-judgment ammunition. Row 2 is `disputed`, a state the skill treats as MSJ-defeating.

**Read at the discovery phase.** Row 4 matters most of the three, because the skill asks what discovery is needed for every element marked `gap` or `needs-discovery`. For causation, that means working out which witnesses, document custodians, interrogatories and requests for admission (RFAs) are called for.

**What an empty row means.** One of the skill's civil guardrails holds that a "gap" does not mean "case over." A gap is a lead, and discovery, a declaration or an expert report can close it. The chart's role is to show where to dig.